While building a service that drafts replies to app store reviews in bulk, a Go developer writes a status check passing only the context and the job's ID. The call doesn't match the method's signature. She has no options to set, so she can't see what is missing.

In the Anthropic Go SDK, the Message Batches service methods that act on a batch take a params struct after the batch ID, even when the struct is empty. A batch is a group of Claude Messages API requests processed asynchronously. The fix is an empty struct literal of the matching type:

```go
batch, err = client.Messages.Batches.Get(ctx, batch.ID, anthropic.MessageBatchGetParams{})

stream := client.Messages.Batches.ResultsStreaming(ctx, batch.ID, anthropic.MessageBatchResultsParams{})

canceled, err := client.Messages.Batches.Cancel(ctx, batch.ID, anthropic.MessageBatchCancelParams{})
```

Each method has its own type: `MessageBatchGetParams` for checking status, `MessageBatchResultsParams` for reading results and `MessageBatchCancelParams` for canceling.